The connect token remains a requirement when the tunnel stack for a Claude Enterprise MCP tunnel runs on your own certificates. Two other requirements drop away: the stack needs no setup token and no access to `api.anthropic.com`. The reason is that an Owner or Primary Owner adds the certificate authority (CA), which you created, in claude.ai. Use this arrangement for a deployment that you can't give a setup token or access to that host.